**Claude Code says an update has installed. Do I have to quit and lose my conversation to get it?**

No. Type `/restart` (or its alias, `/update`) and Claude Code restarts itself, picks your current session back up, and starts running the update it installed. The intended moment to use it is when the footer offers it after an update has finished installing.

Check three conditions first. You need Claude Code v2.1.288 or later, you need to be on a Pro, Max, or Ultra plan, and Claude Code must be a native install on macOS or Linux. WSL is excluded, even though it runs Linux.